**How `ids[]` treats unknown IDs on List Files (Claude API)**

The `ids[]` query parameter of the Claude API's List Files endpoint (`GET /v1/files`) narrows the results to files with the given IDs. If an ID in the list does not resolve to a visible file, the endpoint silently omits it from the results. Deleted files fall into this group. For example, a request naming three IDs, one of which belongs to a deleted file, returns a `data` array with entries for only the two files that are still visible.